**Q: My agent learns about some tools only after the chat has started. Can I give Claude a brand-new tool partway through?**

Yes, in beta on the Claude Messages API. Send the `inline-tools-2026-09-15` beta header and append a message with `role: "system"` at the point where the tool becomes known. Inside that message, a `tool_addition` block (the content block that offers a tool to the model) can carry the tool's complete definition. This is called defining the tool by value, as opposed to pointing at a name already declared in `tools`. It covers two cases: tools nobody knew about when the conversation opened, and tools whose schema changes later on. The header is accepted on the Claude API, Claude Platform on AWS, Claude Models on Google Cloud (Anthropic managed) and Microsoft Foundry.